# How to Color Storage and Third-Party Nodes on a Code Map

These steps apply to a light-theme playground built from code-map.md, the architecture-diagram template of the playground skill in Anthropic's Playground plugin (GitHub repository anthropics/claude-plugins-official). A node is a rounded rectangle standing for one component.

1. **Pick the topic.** Among the template's example topics, a microservices map shows services, queues, databases and API gateways, while a codebase architecture explorer shows modules, imports and data flow.

2. **Sort components into layers.** The light-theme palette defines a node fill for six layers: Client/UI, Server/API, SDK/Core, Agent/Logic, Data and External.

3. **Fill storage nodes.** Databases, caches and storage belong to the Data layer, which uses #fce7f3 (pink-100). The databases on a microservices map get this fill.

4. **Fill outside dependencies.** Third-party services and APIs belong to the External layer, which uses #fbcfe8 (pink-200).

5. **Check the two pinks.** Data and External share a color family, and External is the darker shade. Confirm that each node has the right hex value: #fce7f3 for a database, #fbcfe8 for a third-party API.

6. **Arrange and connect.** Lay nodes out in horizontal bands by layer with consistent spacing. When mapping a specific codebase, the template suggests 15-25 key components with real file paths and 20-40 connections based on actual imports and calls, which suits the modules and imports of a codebase architecture explorer.